# How to save RAG evaluation results in Python, following the Claude Cookbook RAG guide

The Claude Cookbook guide to retrieval augmented generation (RAG), published July 2, 2024, builds a question-answering pipeline over the Claude Documentation in Python. Its Level 2, Summary Indexing, embeds each chunk's heading, text and summary together. After evaluating that level, the notebook records the outcome in three places.

**1. Write one row per question.** A pandas DataFrame holds each question with its retrieval precision, recall, Mean Reciprocal Rank (MRR) and end-to-end correctness.

```python
df = pd.DataFrame(
    {
        "question": [item["question"] for item in eval_data],
        "retrieval_precision": precisions,
        "retrieval_recall": recalls,
        "retrieval_mrr": mrrs,
        "e2e_correct": e2e_results,
    }
)
df.to_csv("evaluation/csvs/evaluation_results_detailed_level_two.csv", index=False)
```

**2. Print the five summary metrics.** Each one is formatted to four decimal places.

```python
print(f"Average Precision: {avg_precision:.4f}")
print(f"Average Recall: {avg_recall:.4f}")
print(f"Average MRR: {avg_mrr:.4f}")
print(f"Average F1: {f1:.4f}")
print(f"End-to-End Accuracy: {e2e_accuracy:.4f}")
```

**3. Store the aggregates as JSON.** The same five values go into a file, labeled with the name of the technique.

```python
with open("evaluation/json_results/evaluation_results_level_two.json", "w") as f:
    json.dump(
        {
            "name": "Summary Indexing",
            "average_precision": avg_precision,
            "average_recall": avg_recall,
            "average_f1": f1,
            "average_mrr": avg_mrr,
            "end_to_end_accuracy": e2e_accuracy,
        },
        f,
        indent=2,
    )
```

The averages and the per-question lists come from `evaluate_retrieval(retrieve_level_two, eval_data, level_two_db)`, which scores only the search step. The accuracy figure and `e2e_results` come from `evaluate_end_to_end(answer_query_level_two, level_two_db, eval_data)`, which scores the final answers.

Open the CSV when you need to know which questions went wrong, and open the JSON file when you need the overall scores for Summary Indexing. The four-decimal formatting applies only to the printed lines, because `json.dump` receives the variables without a format specifier.